**Giving Cowork the files for a review cycle**

To draft reviews, Claude Cowork needs somewhere to read the career framework and somewhere to put each report's draft. One place does both jobs: the working folder. A manager gathers files such as `eng-career-framework.pdf`, `review-template.md` and `team-roster.md`, plus last cycle's reviews, in a folder like `Reviews / 2026-Q1` and points Cowork there. So that the framework and the manager's writing voice stay attached, the folder can be turned into a Cowork project.